In his first week with Claude Code, a data analyst named Kofi keeps a sticky note of commands he has overheard from colleagues. He has also hit an odd error that looks like a fault in the tool, and he doesn't know where to report it.

Two built-in commands cover both needs:

```
/help
/feedback
```

`/help` lists what is available in his current session, so the sticky note can go. `/feedback` files an issue directly from the terminal. It is an alias for `/bug`, so either name works.

Kofi should know what a report contains before sending it. The conversation, including any code in it, is sent to Anthropic, which may use the feedback to improve its products and services.